**Where does the `org:admin` token come from? I'm new to this and only see that Get Federation Rule needs one.**

There are two sources for the OAuth access token that the Claude API's Get Federation Rule endpoint (`GET /v1/organizations/federation_rules/{federation_rule_id}`) requires. The first is to log in from the command line and request the scope:

```bash
ant auth login --scope org:admin
```

The second source is a workload identity federation rule, which is an authorization rule that binds an external OIDC identity to Anthropic and mints an OAuth access token for its target. Whichever route you take, the token must have the `org:admin` scope. An Admin API key is not a third option, because this beta endpoint does not accept Admin API keys.